Beauty Salon CRM by MakeBox reaches beyond salon tasks, according to its Claude marketplace listing. The listing says that users get all MakeBox tools for GoHighLevel, one of the CRMs the plugin can work with, and not only those for salon work. It puts the count at more than 700 actions and names contacts, conversations, calendars, deals and workflows among the areas they cover.